`validation` blocks in the Terraform file for a Claude Enterprise Frontier Safeguards (EFS) Amazon S3 bucket check the format of its string inputs. `bucket_name` takes 3 to 63 lower-case letters, digits and hyphens. `organization_id` takes 1 to 128 lower-case letters, digits, `.`, `_` and `-`. Each of the two begins and ends with a letter or digit. `region` has to name an AWS region, such as `us-east-1`. `user_profile_id` is either empty or `uprof_` plus 1 to 58 letters, digits and `_`, tested by this condition:

```hcl
condition = can(regex("^(uprof_[A-Za-z0-9_]{1,58})?$", var.user_profile_id))
```